JWT-SVIDs, the identity tokens issued by Idira Secure Workload Access (SWA), are short-lived, so something must renew the copy that the Anthropic SDK reads from a file. That file also needs tight permissions: whichever process reads it gains the ability to call the Claude API as the workload, so no one else should have read access. The tool that gets the token from the SWA Agent, stores it and renews it ahead of expiry is spiffe-helper.